A week after a go-ahead, an estimating supervisor tries to reconstruct who approved a bid and what they were looking at. The form has gone back to unapproved, and she wants to know why.

On the claude-for-manufacturing plugin's intake form, three fields are required whenever `bid_decision_state` is not `draft`. `bid_decision_by` names the estimator. `bid_decision_at` is a timestamp with zone. `bid_decision_basis` holds the recommendation the estimator ruled on, for the inquiry and per line, as it stood at `bid_decision_at`.

Her second question is answered by `bid_decision_reset`. It is set when a confirmation lapsed because re-scoring changed the recommendation, and it says what changed and when. In that case the earlier confirmation no longer covers the recommendation, and `bid_decision_state` has returned to `draft`.